During long Claude Code sessions, Patrick skims the transcript and sometimes overlooks a detail that matters. His workaround is to scroll back through everything every half hour.

The feature for this is You should know, provided by the built-in mod `cc-plugin-you-should-know`. A mod is a plugin whose event handlers run inside Claude Code. With this one, a side agent shows a note above the prompt when it finds something you might have missed. It is off until you turn it on, which explains why Patrick has never seen such a note.

He can look it up by running `/plugin` at the Claude Code prompt and searching the **Built-in** tab for `cc-plugin-you-should-know`; before v2.1.333, built-in mods are on the **Installed** tab. If the notes become a distraction, he disables the mod in `/plugin`.